Hana supports a team whose plugin catalog lives in a subfolder of a larger GitHub repository. The organization has `allowManagedPermissionRulesOnly` on, and in Claude Code `/status` lists one of the team's skills as ignored, although the repository appears in the managed allowlist.

The first thing to check is the `path` field of the `github` entry in `strictKnownMarketplaces`. It has to match the path that the marketplace was added with, or both have to omit it. If developers added the marketplace with the path `marketplace`, the entry should carry that same value:

```json
{
  "strictKnownMarketplaces": [
    { "source": "github", "repo": "your-org/approved-plugins", "path": "marketplace" }
  ]
}
```

If the marketplace was added with no path, Hana removes `path` from the entry. This check concerns the exemption for a plugin's `allowed-tools` field, where skills and commands pre-approve tools.